A hotel chain's concierge chat has one line in its system prompt telling Claude to discuss only the guest's reservation. Guests type freely, and Claude's replies appear unchanged. The developer marks the feature as restricted in the plan for Enterprise Frontier Safeguards (EFS).

That single line doesn't earn the label. On Claude Platform, a non-promptable offering is one that reliably limits the instructions, the output, or both, and a limit counts only if the product enforces it. A system prompt alone isn't enough.

To make the concierge non-promptable, the product needs guardrails that enforce the limit, in this case that guests get only answers about their own bookings. Without an enforced limit on either side, the offering is promptable. Each end customer of a promptable offering has to be eligible when first served with EFS.